An equity analyst who covers big-box retailers wants to see how much shoppers charged to their cards at Walmart during 2025, and he wants the result in rows and columns. The Carbon Arc MCP Server, available through the Claude marketplace, lists this kind of request first among its core functions: users ask questions in natural language and get structured data tables in return. The example question on Carbon Arc's listing is nearly his own: "Show me Walmart's 2025 credit card spend". He can add the server with the listing's "Add to Claude" link, type the question as a sentence, and work from the table that comes back. Carbon Arc says the server answers such questions by providing access to proprietary data.